**So I posted an upvote to Glean's feedback endpoint, got a 200 back, and the body was completely empty. Did it actually go through, or did I break something?**

It went through. According to the enterprise-search skill's Glean API reference in Anthropic's claude-tag-plugins repository, a successful call to `/rest/api/v1/feedback` returns `200` with an empty body on real Glean. Glean-compatible backends return `{"status": "ok", "recorded": N}` instead. Either way, a 2xx status means the feedback was recorded. The skill's example discards the body and prints only the status code:

```bash
curl -sS "${GLEAN_BASE_URL}/rest/api/v1/feedback" \
  -H "Authorization: Bearer ${GLEAN_API_TOKEN}" \
  -H "Content-Type: application/json" \
  -d '{"event": "UPVOTE", "trackingTokens": ["token-from-search-result"]}' \
  -w '%{http_code}\n' -o /dev/null
```